Two product leads compare setups. Amara's team has its analytics tool hooked up to Claude, while Dmitri has only a spreadsheet export and a screenshot of a dashboard. Dmitri asks whether he can still get his numbers reviewed.

He can. The metrics-review skill in Anthropic's Product Management plugin (repository anthropics/knowledge-work-plugins) has a path for each of them. When a product analytics tool is connected, written in the skill as the placeholder `~~product analytics`, Claude is told to pull key product metrics for the period, comparison data (previous period, same period last year, targets) and segment breakdowns if available.

With no analytics tool connected, Claude is told to ask the user for three things: the metrics and their values as a pasted table, screenshot or description; comparison data such as the previous period and targets; and context on recent changes, such as launches, incidents or seasonality.